A developer at a holding company loops over its subsidiaries to see which roles can use a Claude connector, and some calls fail with 400 while others fail with 404. On List Connector RBAC Roles (`GET /v1/organizations/connectors/{connector_id}/rbac_roles`), the `organization_id` query parameter picks the organization to read, and the two codes mean different things. A 400 says the value is neither a UUID nor an `org_`-prefixed ID. A 404 arrives when the organization is not a child of the key's parent, when the Connectors API is not available there, or when a key limited to its own organization names a different one. The beta API covers Claude Enterprise organizations only, not Claude Console or HIPAA-readiness-enabled ones. Omitting `anthropic-beta: ce-connectors-2026-09-16` also produces a 404.